`invalid_grant`, when returned by a token refresh in Sign in with Claude (beta), tells an app to treat the user as signed out. The recovery step is to send that user through sign-in again with offline access, the approval that lets an app keep its access. Offline access matters here because a sign-in without it makes no sign-in connection, the lasting link through which an app gets new ID tokens without another sign-in.